Checking a column for null values is one example of what a data quality rule can do. Creating such a rule, putting it on a schedule and managing it afterward can all be requested in natural language from Claude Code when it is connected to an Atlan data catalog. Data quality rule creation, scheduling and management are core capabilities of the Atlan plugin, which is powered by the Atlan MCP server.